**Q: New clinic student here. What would I use in Claude for Legal when a client first comes in, and then to start analyzing the case?**

Two agents in the `legal-clinic` plugin cover those steps. Clinic Intake, run with `/legal-clinic:client-intake`, walks through a structured client intake. It spots issues across practice areas and raises conflict flags. When you move to analysis, Case Memo Scaffold (`/legal-clinic:memo`) produces a case analysis memo scaffolded in IRAC form (issue, rule, application, conclusion), with the research gaps flagged. Both belong to Anthropic's Claude for Legal repository, where each output is a draft for attorney review, not a legal conclusion and not a substitute for a lawyer.